A migration rulebook fresh out of drafting has never been tried against real code, so it needs testing before parallel translation begins. Two exercises do that job, a bakeoff and a pilot, and any rule changes they suggest go into a queue for the human rather than being self-applied. This stage is Step 2 in the Claude Code Migration Kit, a starter kit for large-scale language migrations with Claude Code (GitHub repository anthropics/code-migration-kit-with-claude-code), and the prompt that covers it is `prompts/03-stress-test.md`.